**Why a verified parent domain doesn't cover every agency address in Claude for Government**

Suppose an agency has verified `example.gov` for its Claude for Government tenant, and some staff have addresses ending in `@sub.example.gov`. Those addresses are not covered by the existing verification, even though the names share an ending. The reason is that Claude for Government does not extend a parent domain's verification downward: each subdomain is treated as a domain of its own.